After years of answering the same questions at a call center, a support representative wonders what AI will mean for his job. Ashwin Sreenivas, CTO and co-founder of Decagon, a customer support platform that uses Claude, offered a forecast covering three groups.

For consumers, he predicted that everyone will have access to hyper-personalized, on-demand support, "even at 2AM on Christmas morning." For businesses, he said they can finally give all customers a white-glove experience "without breaking the bank." For human support agents like the representative, he called it a positive shift: they can move away from repetitive questions and focus on building relationships and solving complex problems that require empathy and nuanced understanding. These are Sreenivas's expectations, as quoted in Anthropic's Decagon case study.